Two separate wishes can come up for a research agent on the Claude API: web search output should never be among the cleared results, and any clearing should free no fewer than 5,000 tokens. The first is expressed as `"exclude_tools": ["web_search"]`, which exempts the named tools from clearing. The second is the optional `"clear_at_least": {"type": "input_tokens", "value": 5000}`. Both fields sit in the same edit object, next to `"type": "clear_tool_uses_20250919"`, which selects tool result clearing in the context editing beta (header `context-management-2025-06-27`).